One ticket in an IT-helpdesk tool has passed from Claude Haiku 5.5 to Claude Sonnet 5.6 and is next headed for Claude Opus 5.5. The developer checked only the latest model, and also keeps separate compatibility notes for Amazon Bedrock and Microsoft Foundry.

Both habits need changing. With preserved thinking, whether a switch keeps the reasoning in thinking blocks depends on the pair of models, and it works identically on every platform, so one set of notes is enough.

A history with several switches needs one check per model in it, each against the destination. Here, Claude Opus 5.5 reads Haiku 5.5's blocks but can't read Sonnet 5.6's, so the ticket keeps part of its reasoning. The unreadable blocks are dropped for that request with no error. Moving the conversation between accounts or platforms is a separate question, since some models' blocks are tied to an account.